**Sessions lock the async setting. Do schedules lock it as well?**

*Experienced with Claude Managed Agents sessions, new to scheduled deployments. We have a weekly report deployment. Is `async_tools` frozen at creation there too?*

Not for deployments. A scheduled deployment accepts `async_tools` on create and on update. Each run gets a session that copies the deployment's value, so an update takes effect from the next run, and the session of an earlier run keeps the value it copied.

Expect the same model support check that session creation uses. It runs at two moments: when you turn async tools on, and when you change the deployment's agent while they're on. It covers the agent's model after any overrides and the model of each predefined agent the agent lists, but not the advisor's model.